**`workflow_run.status_ended` ends a run, not the job**

`workflow_run.status_ended` says that one dynamic workflow run in a Claude Managed Agents (beta) session is over. The session normally has more to do: the agent takes a turn on the run's ending notice, which the server sends it, and it can launch another run during that turn. The client therefore rechecks for open runs afterward. One case differs. A run that ended because the session was archived or terminated gets neither notice nor turn, and `session.status_terminated` follows instead.